Priya has just become the only litigator in a logistics company's legal department, and she wants an assistant that understands why her company keeps ending up in disputes and who usually sits across the table. In the litigation-legal plugin of Anthropic's claude-for-legal GitHub repository, the `/cold-start-interview` skill handles this on its in-house path under "Pillar 2 — Landscape". The company profile (entity, industry, jurisdictions, contacts) belongs to Pillar 0, so Landscape is kept to litigation-specific context. It has seven topics: business context, meaning one paragraph on what the company does and why it gets sued; dispute patterns by matter type, frequency and posture; frequent adversaries; the outside counsel bench; frequent fora, the forums where matters are heard; document storage; and conflicts clearance. Her answers go into the practice profile that the skill writes.